The status screen of a restaurant-supply catalog tool shows a multi-agent run as waiting on a stock lookup from the tool's own backend. The developer knows that spending has hit the limit and wonders whether the status is wrong, and whether a reply would be refused.

The status is right. In a multiagent Claude Managed Agents session with a session budget (a hard spend cap shared by all threads), a pending tool ask outranks the cap. When one thread is at `requires_action` and another is at `budget_reached`, the session reports `requires_action`.

The backend answers as usual, here with a `user.custom_tool_result`. Settle events, which resolve work already in progress, are not blocked at the cap, and `user.tool_confirmation` and `user.tool_result` pass as well. The answer does not lift the cap, though. No event resumes work paused at the budget; only changing or removing the budget does.